Dr. Okafor leads a small biology lab inside a biotech company. Her postdocs paste abstracts from PubMed into Claude one at a time and retype details from Benchling whenever they want help thinking through an experiment. She suspects the tools could be linked but does not know which ones are supported.

Claude for Life Sciences is Anthropic's industry solution for this field. Alongside getting-started material, it offers connectors, meaning integrations between Claude and external tools or data sources, for six services: BioRender, PubMed, Benchling, Synapse.org, 10x Genomics and Scholar Gateway. Both tools her postdocs copy from are on that list. Dr. Okafor can ask the company's Claude Enterprise administrator about the PubMed and Benchling connectors first, then check whether the lab uses any of the other four.